`max_workflow_runs_error` never shows up in the `result.error` of a finished run. In Claude Managed Agents (beta) it is an `error.type` that appears only on the `workflow_run.error` event, and it means the server refused to start a dynamic workflow run because the limit of open runs had been reached. That limit is 10 by default. Since the refused start created no run, the event's `workflow_run_id` is `null`.